An independent sponsor knows what he wants in a company, but he compares each new opportunity to that wish list in his head and worries about skipping a test.

The `deal-screening` skill in Anthropic's anthropics/financial-services repository (private-equity plugin) puts the comparison in a table. Each row is a criterion, with Target, Actual and Pass/Fail columns. The ten criteria are revenue range, EBITDA range, EBITDA margin, growth profile, sector fit, geography, deal size / EV, valuation (x EBITDA), customer concentration and management continuity. EV is enterprise value, and EBITDA is earnings before interest, taxes, depreciation and amortization.

The skill's table ships with blank targets, because they come from the fund's own investment criteria. If those criteria are not known, the skill tells Claude to ask the user for them, so the sponsor should have his ranges ready.